A graduate student is done with a journal subscription and deletes its stored sign-in details from Claude. The next day she asks Claude about an article, and it opens the journal's site still signed in to her account.

This is expected with saved logins, Claude's beta feature for signing in to websites in its browser, which is rolling out gradually on Pro, Max, and Ultra plans in the US. Selecting "Remove" on a login under Settings > Capabilities > Saved logins deletes the password, the site, and the username from the list, and the removal can't be undone. It doesn't sign Claude out of sites where it's already signed in, because the browser session is separate from the saved login. To close the journal session, she can ask Claude to sign out, or take control of the browser and sign out herself.